**`skill.md` in the Linear × Claude Managed Agents quickstart**

`skill.md` is the setup guide in the Linear × Claude Managed Agents quickstart, located in `managed-agents/linear` of anthropics/claude-quickstarts. It holds the ordered setup checklist, a debugging table and the known gotchas: workspace-scoped webhooks, `actor=app` OAuth, the 10-second ack rule, retrieve-then-filter, and the open install endpoint. When a user asks to set up, fix or debug the bridge, the project's CLAUDE.md tells Claude to read `./skill.md` and walk the user through it step by step.